Imagine a Java service that authenticates to the Claude API with a service account key scoped to the organization. Passing that key to the Anthropic Java SDK client is not the whole setup, because the service also has to state which workspace it means. The same applies to a personal key with organization scope. In both cases the workspace ID goes in a request header called `anthropic-workspace-id`.